**From a strategy standpoint, why would a small company like WRTN bet on aggregation when it faces global tech giants?**

WRTN, the Claude customer that aggregates consumer AI services in South Korea and Japan, is following a regional pattern that its co-founder Djay Lee says he has watched play out. In Anthropic's case study he explained: "In the last couple of decades in Korea, Japan, and the broader Asian market, we've seen local tech startups outcompete big techs by aggregating and localizing services and creating high loyalty customers in a dense population." The ingredients in his account are bundling services together, adapting them to the local market and building a very loyal customer base where people live densely. WRTN applies that approach to AI services.